A Foundry project offers a shortcut when you provision Claude in Microsoft Foundry, because creating a project also creates a Foundry resource for you. The resource is what holds security and billing configuration for your Claude deployments. The other route is to open the Foundry portal at ai.azure.com and either create a resource directly or select an existing one. In both cases, the resource should be in an Azure region where the Claude model you plan to use is available.